Skills and plugins in @Claude's configuration are inherited as a union along the chain that runs from channel agent scope to workspace agent scope to org-level agent. An agent scope is an overlay bound to a Slack workspace or channel. Per the `config-guide` skill of Anthropic's claude-tag-troubleshoot plugin, such a scope can add skills but cannot remove a parent's, and plugins behave the same way.